# Decision guide: what state is this deployment in?

The `anthropic_beta_deployment` data source, part of the Anthropic Terraform provider (`anthropics/anthropic`, public beta), reports the state of a Claude Managed Agents deployment, a configured instance of an agent. Several read-only attributes have to be read together, because `status` alone has only two values, `active` and `paused`.

**If `status` is `paused`,** read `paused_reason`. It explains why the deployment is paused, and it is non-null exactly when `status` is `paused`. In every other case it is null.

**If `status` is `active`,** check `archived_at` next. An archived deployment has no status value of its own: it reports `active` with `archived_at` set to the time it was archived. A null `archived_at` means the deployment is not archived.

**If the question is whether it runs on a timetable,** look at `schedule`, the recurring cron schedule. A null value marks the deployment as manual-only, while its presence enables scheduled execution. The cron variant includes computed timestamps for the next fire times and for the last run.

**If a `find_one_by` lookup misses an archived deployment,** review the filters. The `include_archived` filter is false by default, which leaves archived deployments out. Setting it to true brings them in, but it cannot be used together with the `status` filter, which accepts `active` or `paused` and is omitted to allow both.

```hcl
data "anthropic_beta_deployment" "with_archived" {
  find_one_by = {
    agent_id         = var.agent_id
    include_archived = true
  }
}
```